Running a one-lawyer office, an attorney who mostly represents injured claimants notices that Claude's demand letters and timelines keep reading as though she were defending. The cold-start-interview skill in Anthropic's litigation-legal plugin points to the likely cause. It says solo practitioners most often adjust two parts of their practice profile, the file of setup answers: the fee structure (contingency percentage or hourly rate) and the side default (plaintiff or defense). According to the skill, a wrong default there skews every demand-letter and chronology output. She can check both entries in `~/.claude/plugins/config/claude-for-legal/litigation-legal/CLAUDE.md` and correct them by hand, or redo the interview:

```
/litigation-legal:cold-start-interview --redo
```